**Box and Datasite connectors for data room diligence**

The Box and Datasite connectors let Claude read an M&A data room directly in Claude Cowork. With Box, diligence runs against the indexed document set, not a downloaded zip. With Datasite, every contract, consent, and schedule in the deal room's index is in scope. Either way the review uses the live index, so late uploads aren't missed. Add one connector for each tool Claude should use; the user controls permissions and access.